Triage, in Anthropic's guide "Using LLMs to secure source code" (May 27, 2026), assesses patching priority, while verification confirms that a finding is exploitable. The guide, written around Claude Opus, says triage has become the bottleneck now that models are "capable of finding a hundred candidates before lunch." Proper triage helps prevent alert fatigue: if too many submitted bugs are duplicates or carry inflated severity, product engineers may stop reading them, even the urgent ones. Open source maintainers are especially likely to be overwhelmed because many different users send them reports.